Researchers who use Benchling, PubMed, 10x Genomics, Scholar Gateway, BioRender or Synapse.org can link those services to Claude through connectors, meaning integrations with outside tools and data sources. The industry solution that offers them is Claude for Life Sciences. A Claude Enterprise administrator supporting a life sciences group can also share its getting-started material with that group.